`claude mcp add-from-claude-desktop` imports MCP servers that you select from Claude Desktop into Claude Code. If one of the selected servers can't be added, the command carries on with the rest and prints one line for each server that failed, with the reason after the server's name:

```text
Could not import my server: Invalid name my server. Names can only contain letters, numbers, hyphens, and underscores.
```

Before Claude Code v2.1.205, the import stopped at the first server that failed.